During a Slack reorganization, Aiko, the operations manager at a research nonprofit, wants Claude quiet in channels for a week. Several analysts message Claude privately every day, and she worries that the pause will cut them off too.

For analysts who have connected a Claude account, it won't. Turning off **Respond in all channels** (or **Respond in channels**) on the Claude Tag **Slack** page doesn't affect direct messages from members with a connected account. A one-to-one DM from such a member runs on that member's own account.

Members who haven't connected an account are a different case: their one-to-one DMs bill to the organization only while Claude is on for their workspace, which can depend on that switch. If Aiko ever wants to stop DMs, the control is the **Allow direct messages** toggle at `claude.ai/admin-settings/claude-tag`, which an Owner changes.